**Q: I assume the Slack × Claude Managed Agents quickstart needs a small database to remember which agent session belongs to which Slack thread. Which one should I set up?**

None. The bridge in `managed-agents/slack` of anthropics/claude-quickstarts is stateless, so it has no database and no mapping table. Its only routing state is the `metadata` of the Managed Agents session, the server-side record of the agent's run. That metadata carries two keys, `slack_channel` and `slack_thread_ts`. The bridge attaches them when it creates the session. When Claude finishes and the session goes idle, the bridge retrieves the session and reads those two values back to decide where in Slack the reply should be posted.